**Q: The probe printed `WARN` beside a drop reason. Bad capture?**

`WARN` means the reason is new to the script. `drop_block_probe.py`, which measures preserved-thinking breaks on the Claude Messages API, flags any `reason` other than `prefix_binding_mismatch`, `model_binding_mismatch` and `organization_binding_mismatch`. Later checks add new `type` and `reason` values to `input_transformations` (beta header `thinking-binding-controls-2026-08-01`), so your own parser should skip unfamiliar entries. In Python, with `body` as the parsed JSON response:

```python
TYPES = {"thinking_dropped", "thinking_mismatch_allowed"}
REASONS = {"prefix_binding_mismatch", "model_binding_mismatch",
           "organization_binding_mismatch"}

known = [e for e in body.get("input_transformations", [])
         if e.get("type") in TYPES and e.get("reason") in REASONS]
```